The OEE reference of Claude for Manufacturing's daily-production-report skill states: "A machine with no data is not a machine at 0% OEE." OEE is Availability × Performance × Quality. Counting a data-less machine as 0% drags the plant average down and, as the reference puts it, invents a maintenance crisis. Of its five sanity checks, the reference singles out the related one, that every asset in the plan appears in the output, as the check most likely to be got wrong.